**Hook scripts delivered through a mounted volume**

A build engineer named Tomasz has written several shell scripts that should run at set points during his team's Claude Code cloud sessions. He is moving them out of the container image and into a Kubernetes volume, and he wants the volume definition right the first time.

In Claude Code self-hosted environments (public beta on Team and Enterprise plans), the runner process executes sessions on your own infrastructure and seeds them from its host config directory, `~/.claude` by default. On Linux with Claude Code v2.1.339 or later, Tomasz can mount a ConfigMap or Secret read-only there or at a folder such as `hooks/`. Because his volume contains hook scripts, he sets this file mode on the volume:

```yaml
defaultMode: 0755
```

He also leaves credentials out of the volume, since sessions are able to read the files in it.